Edit access to a Claude Slides deck lets a teammate work in the deck at the same time as you. It is one of the three levels you can grant with Share, alongside view and comment. While several people are working together, the slide thumbnails show who is on each slide, so you can tell where each teammate is in the deck.